When several reviewers each configure their own approach to contract review, keeping their standards identical becomes harder, especially after a policy changes. Claude addresses this with one common setup: colleagues work from the same configuration, and revising the knowledge base a single time reaches every user. The way to get it is to share a Project, which is available on Claude Team and Enterprise plans.